**Starting a Claude Managed Agents session from the command line**

*Okay, so I've made an agent on my self-hosted Compose stack and I've saved its ID and the environment's ID in shell variables. How do I actually kick off a session, and keep hold of it for later commands?*

Call `ant beta:sessions create` with both IDs and capture the new session's ID:

```bash
SESSION_ID=$(ant beta:sessions create --agent "$AGENT_ID" \
  --environment-id "$ENVIRONMENT_ID" --transform id --raw-output)
```

Note the flag names: the agent goes in `--agent`, while the environment goes in `--environment-id`. On the Docker Compose stack, the environment is the one named `compose-sandbox`. `--transform id --raw-output` reduces the output to the ID. To chat with the agent next, run `ant beta:sessions connect "$SESSION_ID"`.